Tool addition and tool removal gained their own blocks in the Anthropic Go SDK on 2026-07-24, accompanied by a new kind of event called `tool_change`. Developers tracing when the `claude-opus-5` model entered the Go library will find it on the same date, because both changes belonged to version 1.61.0.